DXC Technology runs core systems behind the global insurance industry, according to Anthropic's customer case study on the company. It has 1,100 customers, a group that takes in carriers, brokers and third-party administrators. Those customers run billions of policies on DXC's platforms, and the case study puts the annual premiums that the platforms touch at between five and seven trillion dollars.